**Supporting objects, secrets and the orchestrator log**

Whatever a hook writes out ends up in the orchestrator's log, so a failed attempt to create an object containing a secret should produce a fixed message and not the raw command output. Any object made alongside the runner workload also gets a separate create command, with an already-exists reply treated as success. These rules cover the `spawn-runner` hook for on-demand runners in Claude Code self-hosted environments, which Team and Enterprise plans have in public beta. Each such object takes its name from the order ID, supplied as `CLAUDE_RUNNER_ORDER_ID`.